**Q: How do I run one Claude Managed Agents session without my agent's MCP servers? Setting `mcp_servers` to `[]` gets rejected.**

The 400 error appears when the session's effective `tools` still holds an `mcp_toolset` entry pointing at one of the agent's servers. In Claude Managed Agents (beta), an `agent_with_overrides` object changes configuration for one session, and an omitted `tools` field is inherited, toolset entries included.

Override `tools` in the same create request with those `mcp_toolset` entries removed, and clear `mcp_servers` alongside it. Your `tools` value replaces the agent's list in full, so include every tool you want to keep. For an agent with no skills and no other tools needed, the Python SDK value is:

```python
agent_override = {
    "type": "agent_with_overrides",
    "id": agent.id,
    "tools": [],
    "mcp_servers": [],
}
```